Each row in a Claude Enterprise organization's list of effective spend limits includes a `spend_limit_id`, which identifies the configured limit behind the member's cap. Following that reference to the row itself is a read operation, so the Enterprise Admin API key needs the `read:spend_limits` scope. The Spend Limits API endpoint for it is `GET /v1/organizations/spend_limits/{spend_limit_id}`, which returns exactly one configured limit. Claude Console organizations have no access to this API. The Python SDK equivalent is `retrieve`:

```python
import anthropic

client = anthropic.Anthropic()
row = client.beta.organization.spend_limits.retrieve("spl_01AbCdEfGhIjKlMnOpQrSt")
print(f"amount: {row.amount or 'none'}")
```